Every time Hana, a technical writer, had Claude Code apply her team's style instructions to a draft, she was asked to approve it first. The instructions lived in a skill that asked for no extra access and ran no hooks, so the repeated confirmation felt like wasted keystrokes.

Claude Code 2.1.19 (January 23, 2026) changed this behavior. From that release, skills without additional permissions or hooks were allowed without requiring approval. Hana's style skill met both conditions, so updating to 2.1.19 removed the approval step for it.

The change had a clear boundary. It covered only skills that had neither additional permissions nor hooks, so a colleague's release skill that came with a hook fell outside it. Hana checked her installed version with `claude --version`.